**Detecting a dependency in a package manifest**

Tying a Claude Code plugin suggestion to a project's declared dependencies takes two regular expressions: one that picks out the manifest by its path and one that finds the dependency in the manifest's text. Both are written as JavaScript `RegExp` source strings, and they treat case differently. The path expression is case-insensitive and goes in `file`, while the contents expression is case-sensitive and goes in `pattern`. Together they form one entry of the `manifestDeps` array under `relevance.signals` in `marketplace.json`.